"Your organization has disabled Claude subscription access for Claude Code" leaves a user two options. You can ask your admin to enable Claude Code access for your organization, or you can authenticate with a Console API key instead of your subscription. If you are the admin and don't see an option to enable access, contact Anthropic support at https://support.claude.com.